# Worked Example: Reviewing a Draft with the Playground Plugin

Suppose a writer who uses Claude Code has a draft document and wants to review suggested changes through an interactive tool.

**The plugin.** The writer turns to the Playground plugin, which is kept at `plugins/playground` in the claude-plugins-official GitHub repository from Anthropic. This plugin creates interactive HTML playgrounds. Each playground is a self-contained explorer in a single file that lets a user configure something visually with controls, watch a live preview, and copy out a prompt.

**Setup.** To make the playground skill available, the writer adds the plugin to their Claude Code configuration, which is the installation step for this plugin.

**The template.** Among the skill's templates, `document-critique` matches the task because its purpose is document review. It presents suggestions with an approve/reject/comment workflow.

**The review.** The writer asks for an interactive playground for reviewing the draft. Working through the suggestions, the writer has three actions from the `document-critique` workflow. A suggestion that improves the draft can be approved, one that does not can be rejected, and one that needs a remark can receive a comment.

**The return to Claude.** A playground's workflow ends with the user copying the generated prompt back into Claude. The writer finishes the review, copies the prompt that the playground has generated, and gives it to Claude.